A coding agent on the Claude API might handle routine steps at one effort level and then reach a step that calls for another. Adjusting the top-level effort at that moment changes a request setting, which can restart the prompt cache and cost the conversation its quicker first tokens. The safer route leaves the request configuration steady and makes the change in append-only fashion. That route is per-message effort.